**`ANTHROPIC_API_KEY` and an active subscription**

`ANTHROPIC_API_KEY` is an environment variable that supplies an API key to Claude Code. If you export it in your shell profile or load it from a `.env` file, Claude Code's requests can use that key in place of an active subscription. A profile line that has this effect looks like this:

```bash
export ANTHROPIC_API_KEY=...
```

Run `/status` inside Claude Code to see which authentication method is active.